**Case studies: three teams consider tuning Claude's adaptive thinking**

With adaptive thinking, Claude sets its own reasoning depth for each request. By default it thinks as much as the request and the model's default effort call for, effort being the level that changes how often and how deeply it thinks.

**Team one has no test results.** Its engineers want to raise effort for a recipe assistant as a precaution. They should keep the default until their tests reveal too much or too little thinking.

**Team two sees long reasoning on trivial menu lookups.** Unneeded reasoning is a valid reason to adjust, and effort comes first because it is the main control. The lower choices are `medium`, a moderate amount of thinking that can be skipped on routine questions, and `low`, the least possible, skipped where speed matters most.

**Team three gets quick, shallow itineraries from a route planner.** This also justifies a change. The higher choices are `high`, which brings thinking to most requests that gain from it and deep thinking to complex ones; `xhigh`, readier and deeper than `high`, for long exploration; and `max`, the readiest and deepest. None of the five levels promises a thinking block. Suppose the team picks `high` and replies remain too thin. Prompt guidance is the next step, and since every turn involves planning, a system prompt line fits, as it applies to all turns:

```text
This task involves multistep reasoning. Think carefully before responding.
```

Two further triggers did not arise here: a conversation in which only some turns are hard, and a model that answers without thinking unless asked.